Keeping a useful conversation or a piece of feedback from the standalone Claude Design site means saving it yourself before the site closes on December 14, 2026. Moving the project to Claude won't bring it along, and downloading the project won't capture it either. Chats with Claude, along with comments left on projects and design systems, remain behind in standalone Claude Design and get deleted at some point after the closing date.